**`inferenceCredentialHelperTimeoutSec` in Claude Desktop on 3P**

`inferenceCredentialHelperTimeoutSec`, labeled "Credential helper timeout" in the app, sets how many seconds Claude Desktop on 3P (third-party mode) waits for the credential helper script to finish. That script is the executable that prints the inference credential. The key takes an integer from 1 to 600, defaults to 60, and has been supported since version 1.8089.0. Raise it if the script opens a browser for sign-in. The key is consent required, so a bootstrap-delivered value may wait for user approval.